**Explaining why fast mode is off**

An application hosting a session through the Claude Agent SDK for TypeScript may need to tell its user why fast mode is not active. Release 0.3.219 gave hosts the means by adding the reason to both init messages and result messages. In both places, the field that carries the explanation is named `fast_mode_disabled_reason`.